**We run agents in several workspaces and point them all at one receiver. Does a Managed Agents session webhook tell me which workspace the session belongs to, or only that something happened?**

It tells you. For a session event, the `data` object of a Claude Managed Agents webhook holds five fields:

- `type`: the event type, such as `session.status_idled`
- `session_id`: the session the event concerns
- `organization_id`: the organization
- `workspace_id`: the workspace
- `id`: deprecated, so read `session_id` instead

You can route on `data.workspace_id` straight from the payload. What `data` leaves out is the session's state, because deliveries carry only the event type and resource IDs. For current state, retrieve the session by its `session_id`; in the Python SDK that call is `client.beta.sessions.retrieve(data.session_id)`.